A treasury analyst notices that a consolidation rule he approved earlier today has the wrong filter. It has not gone live yet, and he wonders whether it can simply be changed in place.

TRES Finance supports editing an existing rollup rule while it is in PENDING status. A rollup rule merges repetitive sub-transactions into one entry per day or month. The edit is made by adding a top-level `ruleId: <id>` to the entry sent to the `createSubTransactionRollupRules` mutation.

There is a timing risk. Pending rules may be auto-approved after a delay, so an in-place edit can race with the rule's activation. For that reason, the tres-rollup-rules skill in the TRES Finance plugin for Claude Code tells Claude to prefer creating new rules and to edit a pending rule only when the user explicitly asks. The analyst therefore has to state plainly that he wants the pending rule edited.